An agent that supports a property-management dashboard has saved files in many nested folders: buildings, then units, then repair histories. The developer wants an overview screen showing the upper part of that hierarchy, and his first attempt was to retrieve every path and cut each string short in application code.

With Claude Managed Agents, this content sits in a memory store, a collection of small text documents (memories) that persists across sessions and is in public beta. The Python SDK method `client.beta.memory_stores.memories.list` takes a `depth` parameter that bounds how far the tree walk goes, which is the control an overview screen needs.

`depth` works alongside `path_prefix`: the prefix, written with a trailing slash such as `"/buildings/"`, scopes the listing, and `depth` limits the walk. Hierarchical listings include directory-like entries with `type: "memory_prefix"`, which carry only a `path` and can be drawn as folders.